# Decision guide: which Zoom AI Companion object handles the job on Windows?

In the Zoom Meeting SDK for Windows, AI Companion (Zoom's AI-powered meeting features) is split between one controller and its feature helpers. This guide follows the partner-built Zoom plugin in Anthropic's knowledge-work-plugins repository.

**Does the task affect all AI features together?** Use `IMeetingAICompanionController`, returned by `meetingService->GetMeetingAICompanionController()`. Global controls, such as turning every AI feature on or off, live there.

**Does the app need to learn what cannot be switched off?** Implement `IMeetingAICompanionCtrlEvent`, the controller's event interface. Its `onAICompanionFeatureCanNotBeTurnedOff(IList<AICompanionFeature>* features)` callback supplies the features that cannot be turned off, which the app reads with `GetCount()` and `GetItem(i)`. On the same interface, `onHostUnsupportedStopNotesRequest()` tells the app that the host's client doesn't support stopping Notes.

**Is the task about meeting summaries?** Get `IMeetingAICompanionSmartSummaryHelper` from the controller. The plugin's complete example wraps this in a `SmartSummaryManager` class. Its `Initialize(IMeetingService*)` method calls `GetMeetingAICompanionController()` and then `GetMeetingAICompanionSmartSummaryHelper()`, and a null result from either makes it return false. With both in hand, it passes a handler implementing `IMeetingAICompanionSmartSummaryHelperEvent` to the helper's `SetEvent`.

**Is the task to show the legal notice for AI Query, the meeting question-and-answer feature?** Use `IMeetingAICompanionQueryHelper`. Calling `IsAICompanionQueryLegalNoticeAvailable(isAvailable)` fills in a bool out-parameter. When it comes back true, `GetAICompanionQueryLegalNoticesPrompt()` and `GetAICompanionQueryLegalNoticesExplained()` each return a `const zchar_t*`, and the app displays the notice to the user.